One way to test a claimed theorem is to apply it to the best-known object it covers, for instance ζ(s), the Ramsey number or the Collatz map, and see whether a known open problem would then be settled. The tester locates the step relying on a generic property and checks whether the canonical hard instance really has it; the math-olympiad skill's verifier patterns file says the gap always lies where the instance lacks it. Anthropic's math-olympiad plugin lists this check as Pattern 4, "Would it prove a famous open problem?"